Switching a Claude request from your operator service account to a linked customer means swapping the credential. Under Claude Platform Linked billing (beta), an HTTP caller puts the customer's OAuth access token in the `Authorization` header as a bearer token and sends no `x-api-key` header. An `ant` CLI user sets `ANTHROPIC_AUTH_TOKEN` for the command. Keep `ANTHROPIC_API_KEY` unset, because some clients send the key instead. In the Anthropic Python SDK, the client's authentication token argument is `auth_token`:

```python
client = anthropic.Anthropic(auth_token=customer_access_token)

message = client.messages.create(
    model="claude-opus-5-6",
    max_tokens=1024,
    messages=[{"role": "user", "content": "Hello, Claude"}],
)

for block in message.content:
    if block.type == "text":
        print(block.text)
```